# A Production Timeline for a Product Launch, Using `/campaign-plan` Benchmarks

The `/campaign-plan` command in Anthropic's marketing plugin (repository `anthropics/knowledge-work-plugins`) runs the campaign-plan skill, which builds content calendars by working backward from milestones. Its production timeline benchmarks give each asset a lead time. The timeline below assumes that every asset goes live on launch day.

**2-4 weeks before launch.** Video content starts, covering script, production and editing. An ebook or whitepaper needs the same window for outline, draft, design and review.

**5-7 business days before.** Work on the landing page begins, through copy, design, development and QA (quality assurance).

**3-5 business days before.** The blog post enters research, then draft, review and publish.

**2-3 business days before.** The email campaign goes through copy, design, test and send.

**1-2 business days before.** Social media posts are drafted, designed and scheduled.

**From launch onward.** The skill names five success metrics for a product launch campaign:

- Signups or trials show adoption of the new product.
- Activation rate tracks users who complete the key first action.
- Media coverage counts earned media hits.
- Social buzz covers mentions, shares and any engagement spike.
- Feature adoption measures usage of the specific launched features.

The calendar and the metrics both belong to the full campaign brief, which the skill tells Claude to present with clear headings and formatting. Claude is then to ask whether the user would like one of four follow-ups: diving deeper into any part of the brief, drafting specific content pieces from the calendar, creating a competitive analysis to inform the messaging, or adjusting the plan for a different budget or timeline.